**List Bundles (Claude Tag, Anthropic beta API)**

List Bundles returns the organization's Claude Tag Bundles, newest first by `created_at`. A Bundle is an object with a name, description and instructions that can hold Plugins, GitHub repositories, credentials and domains.

```
GET /v1/organizations/claude_tag/bundles
```

The listing has one exclusion: a Bundle that Claude Tag manages for itself is not listed.